**Q: Can I reuse a matter name from a case I closed last year when I open a new one in the litigation-legal plugin?**

Not through the `new` subcommand. In the litigation-legal plugin of Anthropic's claude-for-legal GitHub repository, each matter has a slug, a short lowercase name with hyphens such as `zenith-renewal`. The first step of `/litigation-legal:matter-workspace new <slug>` tells Claude to confirm that the slug is not already present in either of two places: `matters/<slug>/`, where open matters live, or `matters/_archived/<slug>/`, where closed ones go. A slug belonging to an archived matter therefore counts as taken. If the name turns up in either folder, the `matter-workspace` skill has Claude ask you to pick a different slug before the intake interview begins.